**Q: Where does ncr-writeup sit among the other Claude for Manufacturing skills, and how is it measured?**

It opens two of the plugin's chains of skills. In Chain 2, inspection to CAPA (corrective and preventive action), `ncr-writeup` is step 1 and feeds `root-cause-capa`. In Chain 5, supplier escape to alternate source, it is also step 1, and when the cause turns out to trace to purchased material, that chain continues through `root-cause-capa` into sourcing.

Two metrics apply to the skill. One is nonconformance closure time. The other is escape response time, the clock that runs from detection to the customer being notified.